A unified view of how Claude is used across an organization is what security teams get from records of user logins, admin actions and configuration changes, according to Anthropic. The company calls these records activity events. They cover two products, Claude Enterprise and the Claude Platform, and teams access them programmatically through the Claude Compliance API.